Work on Gem projects from inside Claude is covered by four tools. Retrieval is named `get_project`, saving is `save_project`, archiving is `archive_project`, and enrollment edits fall under `edit_project_enrollment`. This group of project tools comes from the Gem MCP, the tool set shown on Gem's plugin page in the Claude marketplace on claude.com, which brings Gem recruiting data into Claude.